**Unsandboxed shell commands in Claude Desktop Code sessions**

Unsandboxed shell commands are commands in a Claude Desktop Code session that run without the network and filesystem sandboxes. They can reach hosts that `allowedEgressHosts` doesn't list, change files outside `allowedWorkspaceFolders`, and read files outside the working directories. Administrators have two responses. For devices where the sandbox can't run, they turn off Code in the configuration deployed to those devices. For SSH hosts, they can refuse sessions in which the sandbox from their policy can't start.